A survey-analysis product runs one worker process per client, and its developer worries about a mix-up: a bug in one worker might charge the wrong company's Claude organization. She would like each worker to hold a credential that can only ever charge its own client.

Linked billing, in beta on the Claude API, supports this through customer tokens. Normally only the app's operator service account, a non-human account in the developer's Claude organization, can bill linked customers. A customer's own OAuth access token counts as that account, but with a narrower reach: a request sent with it can bill that one customer and no other. If the worker for a retail client uses that client's access token, its requests can't land on the bill of another linked customer.